A board game shop runs a rules assistant written in Rust. Every customer question goes to Claude with the same long set of instructions and rulebook text in the system prompt, and the developer wants that unchanging part reused between requests.

Prompt caching on the Claude API suits a long, repeated system prompt. With the beta Rust SDK, he wraps the prompt in a `TextBlockParam`, which is a text block for a request, and marks it with `.cache_control(CacheControl::ephemeral())`. The block then goes to the `system` setter inside an array, as `params.system([system])`. In this code, `long_system_prompt` holds the rulebook text, `params` is his `MessageCreateParams`, and `client` comes from `Client::from_env()`:

```rust
use anthropic::types::messages::{CacheControl, TextBlockParam};

let system = TextBlockParam::new(long_system_prompt).cache_control(CacheControl::ephemeral());
let message = client.messages().create(params.system([system])).await?;
```